A finance analyst asks Claude in Slack for `2025/march.csv` from the team's Cloud Storage bucket, and Claude can't find it, although files at the top level of the bucket load normally. An admin recently restricted which URL paths Claude may use.

That restriction is the cause. When a Google Cloud connection in Claude Tag's federated agent access has **Path prefixes** on `storage.googleapis.com`, the Cloud Storage JSON API can't find objects with a slash in their name, and `gcloud storage` can't read objects in folders.

The admin fixes it in the connection's **Edit connection** dialog by also listing the bucket's XML API path, such as `/example-reports/` for a bucket named `example-reports`, and having Claude use the XML API for those objects. The trailing slash has to stay, because `/example-reports` also matches other buckets, such as `example-reports-private`.